**Polling until a Message Batch completes**

To find out when a Message Batch has completed, a program using the Claude API can poll, that is, repeat a request at intervals and inspect each response. The request to repeat is `GET /v1/messages/batches/{message_batch_id}`. Sending it many times for one batch works because the operation is idempotent. In the Message Batches API, this polling endpoint is called Retrieve a Message Batch.